**My team points Claude Code at an internal proxy with `ANTHROPIC_BASE_URL`. Do we still get prompt caching, and where does it happen?**

You may, but it isn't guaranteed. With a custom `ANTHROPIC_BASE_URL` or an LLM gateway, the prompt cache lives at whichever destination your requests are forwarded to, since caching takes place server-side where the model is served. Whether it functions at all is up to the gateway. The deciding factor is how the gateway treats the `cache_control` markers that Claude Code attaches to mark content for caching: it might forward them, reject them or strip them, and each leads to a different result.